To run security scans in GitHub Actions through Amazon Bedrock instead of with a Claude API key, a workflow needs three changes. It grants `id-token: write` under `permissions`. It adds an `aws-actions/configure-aws-credentials@v4` step with `role-to-assume: ${{ vars.AWS_ROLE_TO_ASSUME }}` and `aws-region: us-west-2`. Finally, it passes the scan step these inputs:

```yaml
          use_bedrock: "true"
          default_sonnet_model: us.anthropic.claude-sonnet-5
          default_opus_model: us.anthropic.claude-opus-4-8
```

The scan step is the Claude Security plugin's action, referenced as `anthropics/claude-plugins-official/plugins/claude-security`.